**Before I touch our production Claude Enterprise organization: where is the Google Cloud KMS option, and what's the safe way to try it?**

Try it in a separate organization. Adding a customer-managed encryption key (CMEK) on Claude Enterprise can't be undone, and it turns off or changes some features for every user.

The setting is in claude.ai. Under **Organization settings**, open the Data and privacy page (`claude.ai/admin-settings/data-privacy-controls`), find **Encryption keys**, and click **Add key**. Enter a **Display name**, select **Google Cloud KMS**, tick the checkbox confirming that you have read the CMEK documentation, and click **Continue**. The key's resource name comes next. You need to be an Owner or Primary Owner to do this.